Keycloak issues a token to a self-hosted Claude Managed Agents agent even when the agent's user lacks a role. Rejection happens later, at the MCP server, and nothing but that server's audience and scope checks stops such a token. For this reason realm setup includes having the MCP server's owner complete the server's own setup steps.